**My browser tool isn't Playwright. How is it supposed to locate the Chromium that comes built into Claude Code cloud sessions?**

Through the usual Chrome names. The Claude Code 2.1.318 changelog added those names to cloud sessions so that tools other than Playwright can find the built-in Chromium. It mentions two ways of finding it: `google-chrome` and `CHROME_PATH`. A tool that looks for a browser under either of these can reach the built-in Chromium in a cloud session. The browser found this way is still the built-in Chromium, since the entry added names for it rather than a different browser.